# Troubleshooting Guide: Damaged PDFs and Difficult Tables

This guide matches common PDF problems to techniques from REFERENCE.md, the advanced reference of the pdf skill in Anthropic's anthropics/skills repository.

**The file appears corrupted.** REFERENCE.md lists two qpdf commands for attempting a repair of the PDF structure, and it describes them as an attempt. A third command writes detailed structure to a text file for debugging.

```bash
qpdf --check input.pdf
qpdf --fix-qdf damaged.pdf repaired.pdf
qpdf --show-all-pages input.pdf > structure.txt
```

**A table has a complex layout.** The Python library pdfplumber accepts a settings dictionary in `extract_tables`. The example in REFERENCE.md sets both the vertical and horizontal strategy to `"lines"`, with a snap tolerance of 3 and an intersection tolerance of 15. To debug the extraction visually, it renders the page at resolution 150 and saves the picture.

```python
import pdfplumber

with pdfplumber.open("complex_table.pdf") as pdf:
    page = pdf.pages[0]
    table_settings = {
        "vertical_strategy": "lines",
        "horizontal_strategy": "lines",
        "snap_tolerance": 3,
        "intersection_tolerance": 15
    }
    tables = page.extract_tables(table_settings)
    img = page.to_image(resolution=150)
    img.save("debug_layout.png")
```

**You need page images without writing code.** The poppler-utils tool `pdftoppm` converts pages from the shell. Running `pdftoppm -png -r 300 document.pdf output_prefix` gives PNGs at resolution 300. For a closer look at pages 1 through 3 only, run `pdftoppm -png -r 600 -f 1 -l 3 document.pdf high_res_pages`. When JPEG output with a chosen quality is preferred, run `pdftoppm -jpeg -jpegopt quality=85 -r 200 document.pdf jpeg_output`.